While reviewing the plugins his firm uses, a legal operations engineer opens the file that handles removing community skills and finds it very short. He wonders where the step-by-step procedure is kept.

In the Legal Builder Hub plugin of Anthropic's claude-for-legal repository, the `uninstall` skill holds the safety rules and points elsewhere for the detailed procedure. It tells Claude to run the `uninstall` workflow from the `skill-manager` reference skill against the skill that the user named. It also tells Claude to load `skill-manager` before doing substantive work, because the detailed uninstall, disable and re-enable workflows live in that reference skill. The engineer should therefore read `skill-manager` to see the full removal steps.